The nightly job that turns a choir's rehearsal notes into member newsletters runs under its own AWS role. An administrator allowed that role to run inference, yet the job is refused as forbidden, and the message mentions a token action nobody had granted.

On Claude Platform on AWS, inference permission alone is not enough. The calling IAM principal (the user or role making the request) needs three actions:

```
aws-external-anthropic:CreateInference
sts:GetWebIdentityToken
sts:TagGetWebIdentityToken
```

`aws-external-anthropic:CreateInference` is granted on the workspace. The other two belong to STS, the AWS token service.

A 403 `permission_error` that names `sts:GetWebIdentityToken` or `sts:TagGetWebIdentityToken` means this grant is missing. The administrator should read which principal the error message names and give that principal both STS actions, even when the message mentions only one of them.